A sponsor is annoyed to hear that the plan he signed may be rewritten after the first phase, and he asks whether the analysis failed. The modernize-brief command of the code-modernization plugin expects exactly this outcome. It treats Phase 1 as a pilot and the Modernization Brief as a hypothesis.

When a phase's units share one recipe, such as an uplift over many projects or a transform over many similar modules, the entry criteria name one representative unit as the first slice. The pilot may surface a delta the analysis missed, a prerequisite that reorders the phases, or an environment fact nobody wrote down. The brief says such findings are expected to revise it and that regenerating it after the pilot is the normal path.

The stated reason: "Legacy systems hide their surprises in the build and the runtime, not the source."